`wait` is the tool that Claude calls on the Claude Messages API when a slow async tool is still running and Claude has nothing else to do or say until a result arrives. Any application that uses async tools, where a call is first answered with `status: "running"`, must declare it in `tools`:

```json
{ "type": "wait_20261101", "name": "wait" }
```

The application is the party that answers a `wait` call, which places the waiting on the application's side.